A backend developer is launching a new invoicing component on Friday. She wants it registered in PagerDuty by script, after first checking that nobody has already done so.

The `pagerduty-api` skill in Anthropic's `claude-tag-plugins` repository covers both steps. `GET /services` lists services and accepts `query`, `team_ids[]`, `include[]` (`escalation_policies`, `teams`, `integrations`) and `sort_by` (`name` or `name:desc`). If nothing matches, `POST /services` creates one with a body of this shape:

```
{"service":{"type":"service","name","description","escalation_policy":{...},"alert_creation":"create_alerts_and_incidents","incident_urgency_rule":{...},"auto_resolve_timeout","acknowledgement_timeout"}}
```

Keys shown without values are hers to fill in. Afterwards, `/services/{id}` addresses that one service and supports GET, PUT and DELETE, so she can read it, change it or remove it.